Giving one session a different skill set or MCP server, while leaving the underlying agent exactly as defined, became possible in Claude Managed Agents on June 30, 2026. Five parts of the configuration could be swapped for a single session: skills, MCP servers, tools, system prompt and model. The change was made when the session was created, by sending `agent` with `type: "agent_with_overrides"`.